A connector written for a property-management firm loops over the body of a response about Claude organization events as though it were a bare list, and it crashes on the first run because the body is an object.

The Compliance API Activity Feed (`GET /v1/compliance/activities`) wraps its records. A successful response is a JSON object with four fields: `data`, which is an array of `Activity` records, plus `has_more`, `first_id`, and `last_id`. A response to a `limit=1` request looks like this, with the record shortened to three fields:

```json
{
  "data": [
    {
      "id": "activity_01DeFgHjKmNpQrStUvWxYzAb",
      "created_at": "2026-04-10T08:09:10Z",
      "type": "claude_chat_created"
    }
  ],
  "has_more": true,
  "first_id": "activity_01DeFgHjKmNpQrStUvWxYzAb",
  "last_id": "activity_01DeFgHjKmNpQrStUvWxYzAb"
}
```

The fix is to iterate over `data` and read the other three fields from the top level. The call needs a key with the `read:compliance_activities` scope.